After a morning on one client's file, Marcus, an associate at a small firm, needs to turn to a different client's renewal. In the regulatory-legal plugin from Anthropic's claude-for-legal repository, each engagement is a "matter" with a short name called a slug, and the matter-workspace skill changes which one is active:

```
/regulatory-legal:matter-workspace switch zenith-renewal
```

The skill instructs Claude to check first that `matters/<slug>/matter.md` exists. If the file is missing, Claude offers `/regulatory-legal:matter-workspace new <slug>` so the matter can be created. If it is there, Claude edits the `Active matter:` line in the practice-level CLAUDE.md, the plugin's practice profile, so that it reads `Active matter: <slug>`, here `Active matter: zenith-renewal`. Finally, Claude shows Marcus the matter.md summary, which lets him confirm he is on the right matter before he starts working.